Skills in Anthropic's Small Business plugin loop through a merchant's locations when reading payments from a connector that lists only one location per call. That connector also provides line-item orders, inventory counts, a catalog with images, and payouts, although the plugin's connector map cautions that a production account may structurally lack the payouts. The connector with these traits is Square.